To work on any platform, an Agent Skill needs file paths that every platform accepts. `scripts/helper.py` and `reference/guide.md` meet that test. Their backslash counterparts, `scripts\helper.py` and `reference\guide.md`, do not, since Unix systems produce errors with them. Writing the Skill on a Windows machine is no exception to the rule. The portable form is the Unix-style path with forward slashes, and the Windows-style path is an anti-pattern to avoid.